The `lead-triage` skill in Anthropic's Small Business plugin prescribes how Claude should finish a run. First comes one line on what the triage produced. After that, Claude names the most relevant next step along with its trigger phrase, the words the owner can say to start it. Usually that step is "call list" (`/call-list`), which adds calendar blocks around the ranking of leads.